Support for thinking blocks, the response blocks that carry Claude's reasoning in the Claude API, covers these model IDs:

- Fable: `claude-fable-5-2`, `claude-fable-5-1`, `claude-fable-5`
- Mythos: `claude-mythos-5-2`, `claude-mythos-5-1`, `claude-mythos-5`, `claude-mythos-preview`
- Opus: `claude-opus-5-6`, `claude-opus-5-5`, `claude-opus-5`, `claude-opus-4-8`, `claude-opus-4-7`, `claude-opus-4-6`, `claude-opus-4-5-20251101`
- Sonnet: `claude-sonnet-5-6`, `claude-sonnet-5-5`, `claude-sonnet-5`, `claude-sonnet-4-6`
- Haiku: `claude-haiku-5-5`, `claude-haiku-4-5-20251001`

Two of the IDs, those for Claude Opus 4.5 and Claude Haiku 4.5, end in a date.